A 409 on the environment during `ant apply` leaves the Linear × Claude Managed Agents quickstart without its agent too, because the environment comes first in the creation order. Since `ant apply` cannot adopt a resource that already exists, there are two ways forward:

- New environment: edit `name` in `environments/linear-assistant.yaml`, then run `ant apply agents environments` again.
- Existing environment: remove `environments/linear-assistant.yaml`, put the environment's ID in `.env` as `CLAUDE_ENVIRONMENT_ID`, then run `ant apply agents`.

The conflict arises because each environment name can be used only once per workspace, and the workspace already contains `quickstart-linear-assistant-env`.